**The `transformations` field on image blocks**

`transformations` is an optional field on an image content block in a Claude Messages API request. Setting its `oversized_image` key to `"error"` makes the API reject an image that would otherwise be resized server-side. It guards pipelines that resize images before upload, where a new image source or a move to a model on another resolution tier can bring resizing back unnoticed.

```json
{
  "type": "image",
  "source": { "type": "base64", "media_type": "image/png", "data": "..." },
  "transformations": { "oversized_image": "error" }
}
```